**Getting `AnthropicInvalidDataException` from `create()` after passing a `JsonValue` to `maxTokens`. The same trick was accepted for `stopSequences`. Bug?**

That is expected behavior in the Anthropic Java SDK. Handing a `JsonValue` to a builder method sets a documented JSON body parameter or property to a value that is undocumented or that the SDK doesn't support, such as a string where a list is documented:

```java
MessageCreateParams params = MessageCreateParams.builder()
    .maxTokens(1024L)
    .addUserMessage("Hello, Claude")
    .model(Model.CLAUDE_OPUS_5_6)
    .stopSequences(JsonValue.from("STOP"))
    .build();
```

Three values on a Messages request are excluded: `model`, `maxTokens`, and a non-null `thinking` value. The SDK reads those itself before sending the request, so both `create()` and `createStreaming()` throw `AnthropicInvalidDataException`. Set `maxTokens` the ordinary way, as in `maxTokens(1024L)`. For a model that has no constant, `Model` offers `of()`.